Nautical names run through a sailing route planner's codebase: its tools are called `tide_table` and `harbor_lookup`. The developer wants the step where a stronger model reviews the passage plan to be called `first_mate`.

The review step is the advisor tool on the Messages API, a beta feature that lets a faster executor model consult a higher-intelligence advisor model. It can't be renamed. Both identifiers are required strings with exactly one allowed value: `type` must be `"advisor_20260301"` and `name` must be `"advisor"`. "First mate" can remain a label in the app's own interface. With the Python SDK:

```python
response = client.beta.messages.create(
    model="claude-sonnet-5",
    max_tokens=16000,
    betas=["advisor-tool-2026-03-01"],
    tools=[{"type": "advisor_20260301", "name": "advisor", "model": "claude-opus-5-6"}],
    messages=[{"role": "user", "content": "Plan a three-day coastal passage."}],
)
```

The hyphenated date in the beta header differs in format from the `type` value, so each string should be copied exactly.